**Side by side: model coverage for mid-conversation system messages on three platforms**

Mid-conversation system messages add a system instruction partway through a Claude conversation without invalidating the cached prefix. The feature is limited to select models, and the list varies by platform. This table compares the Claude API and Claude Models on Google Cloud (Anthropic managed), which share one list, with Amazon Bedrock.

| Model | Claude API and Google Cloud (Anthropic managed) | Amazon Bedrock |
| --- | --- | --- |
| Claude Fable 5.2 | Yes | Not listed |
| Claude Fable 5.1, Claude Fable 5 | Yes | Yes |
| Claude Mythos 5.2 | Yes | Not listed |
| Claude Mythos 5.1, Claude Mythos 5 | Yes | Yes |
| Claude Opus 5.6 | Yes | Not listed |
| Claude Opus 5.5, Claude Opus 5, Claude Opus 4.8 | Yes | Yes |
| Claude Sonnet 5.6 | Yes | Not listed |
| Claude Sonnet 5.5 | Yes | Yes |
| Claude Haiku 5.5 | Yes | Yes |

The first column totals 13 models and holds for two products, the Messages API and Claude Managed Agents. The Amazon Bedrock column totals nine models and covers the Messages API alone.

Amazon Bedrock (`bedrock-runtime`) has its own listing with a different set of models, and it offers the feature through InvokeModel only, not Converse. The Amazon Bedrock column above says nothing about it.

As for data handling, the feature is eligible for zero data retention, although restrictions apply to Covered Models. It is also eligible for HIPAA readiness.